The account limit for linked cloud accounts on Claude Platform is 10 accounts on each cloud by default. A linked cloud account is an AWS account, Google Cloud project, or Azure subscription that an organization has proved it administers. Organizations that are linked together in the Verification Portal share the limit. Once it is used up, the portal says "Account limit reached".